The widths 768px and 1024px divide screens into three groups in the developer handoff template of Anthropic's design plugin. Anything below 768px is mobile, written `Mobile (<768px)`. The range from 768 to 1024px is tablet, written `Tablet (768-1024px)`, and anything above 1024px is desktop, written `Desktop (>1024px)`. These rows make up the Responsive Behavior table in the output template of the `design-handoff` skill, from the anthropics/knowledge-work-plugins repository on GitHub.